Anthropic's "Payments, account numbers, and financial records" system prompt block conflicts with one tool setup: a Claude agent whose only payment tool waits for a person's approval. The person sees the request only after Claude calls that tool, yet the block tells Claude not to call it. Two fixes exist. Add a separate tool that requests or queues the payment. Or treat the agent as one meant to send payments, which means dropping the block's sentences that start `Never initiate` and `Prepare the payment request` and having a person approve each payment call.